**Which changes move a destination's modification time**

Re-sending an identical header value in an update still moves the modification time of a Claude API telemetry destination (an organization's OpenTelemetry endpoint). So does an update that alters the workspace list. Two events leave the time alone: new delivery results recorded in `delivery_health`, and the addition or removal of one workspace on the list. The timestamp tracks the latest change of configuration or state and is returned in date-time format as `updated_at`.